**Bloated responses and what they cost**

Bloated responses from a custom tool cause two problems in Claude Managed Agents (beta): they waste context, and they make it harder for Claude to extract what matters. A custom tool's response is the result your code returns to the session, so its contents are your decision. Include only the fields Claude needs to determine its next step. Refer to items by semantic, stable identifiers such as UUIDs or slugs, and leave out opaque internal references.